**Switching a Claude button from light to dark**

To show the dark variant of a Claude Platform OAuth (beta) sign-in or Linked billing button, four CSS variables need new values: `--claude-button-fill`, `--claude-button-fill-hover`, `--claude-button-text` and `--claude-button-border`. The button's supplied CSS already has a class that sets all four. Keep `claude-button` on the element and put that second class, `claude-button-dark`, next to it.

```html
<a class="claude-button claude-button-dark" href="/auth/claude">
  <!-- inline logo SVG -->
  Sign in with Claude
</a>
```